**Q: After moving from Claude Sonnet 4.6 to Claude Sonnet 5.6, do I keep dividing the input price by ten to get the prompt cache read price?**

No. A cache read is billed as a percentage of the base input price, and the percentage depends on the model:

- **2.5%:** Claude Fable 5.2, Mythos 5.2, Fable 5.1 and Mythos 5.1
- **5%:** Claude Opus 5.6, Opus 5.5, Sonnet 5.6 and Sonnet 5.5
- **10%:** models such as Claude Sonnet 4.6

Dividing by ten worked for Sonnet 4.6, where 10% of $3 gives $0.30 per million tokens. Sonnet 5.6 belongs to the 5% group, and 5% of its $2 input price is $0.10 per million tokens. The old shortcut would double your estimate.